**`/effort auto` in Claude Code**

`/effort auto` resets Claude Code's effort level to the default for the current model. That default is tuned per model to the level where most tasks finish without overspending. To get a session at the default, launch with plain `claude` and then run the command. The middle run of the effort comparison exercise (low, default, max) does exactly this, moving up from the low run's folder first:

```bash
cd .. && mkdir effort-default && cd effort-default && claude
# then run /effort auto
```